Quick name lookups in a genealogy app go to `claude-haiku-4-5-20251001`, and tangled family-tree puzzles go to `claude-opus-5-5`. The developer wants Claude to reason before answering and plans one shared block of settings for both routes.

On the Claude API, this feature is called thinking, and the field that configures it is named `thinking`. Both models support it. What a given value of the field does depends on the Claude model, however, so the developer should choose the value per model and check each route separately. The response's usage shows how much thinking took place:

```json
{
  "usage": {
    "input_tokens": 64,
    "output_tokens": 505,
    "output_tokens_details": {
      "thinking_tokens": 163
    }
  }
}
```

Here 163 of the 505 billed output tokens went to thinking. Thinking has no separate price, and its tokens are billed as output.